Planning a move from Anthropic's hosted Managed Agents service to a server her team operates, the developer of a veterinary clinic's appointment assistant drafts a second client class, one for each backend, and dreads keeping them in step. The second class isn't needed. A self-hosted Claude Managed Agents server offers the same API as the hosted service, so the existing calls stay as written.

Two settings differ. The base URL becomes the address of her server, and the credential is a server API key, not a Claude API key. The official SDK and the `ant` CLI pick these up from `ANTHROPIC_BASE_URL` and `ANTHROPIC_API_KEY`. Any raw HTTP request that names `https://api.anthropic.com` needs that address replaced by `$ANTHROPIC_BASE_URL`. Self-hosting requires access, which her company requests through its Anthropic account team.